**Choosing an API for Claude Enterprise cost questions**

A report of usage and cost broken down by user or by time bucket comes from the Analytics API. Tracking spend by cost code is done with project tags (beta), which can be set through the Admin API. Capping what a member may spend in usage credits, or approving a member's request for a higher cap, goes through the spend limit endpoints of the Claude Enterprise Admin API. That API is a public beta open to organizations on Enterprise plans that have usage credits turned on.